**Q: My manager wants weekly MTTA and MTTR numbers out of PagerDuty. Is there an endpoint for that?**

There is, although PagerDuty's analytics endpoints are available on some plan tiers only. The pagerduty-api skill in Anthropic's claude-tag-plugins repository lists `POST /analytics/metrics/incidents/all` for aggregate incident metrics: MTTA (mean time to acknowledge), MTTR (mean time to resolve) and counts.

```json
{"filters":{
   "created_at_start":"<start>",
   "created_at_end":"<end>",
   "service_ids":["<service id>"]},
 "aggregate_unit":"week",
 "time_zone":"<time zone>"}
```

`aggregate_unit` can be `day`, `week` or `month`. A per-service breakdown comes from `POST /analytics/metrics/incidents/services`, which takes the same body shape, and a per-policy breakdown from `POST /analytics/metrics/incidents/escalation_policies`. Responder workload metrics are at `POST /analytics/metrics/responders/all`.